Years of shell work have trained Elena, a systems administrator, to delete and jump over words by reflex. She wants to know whether typing in Claude Code's prompt follows the same habits, and whether a keybinding preference in her settings still matters.

Claude Code 2.1.261 changed the prompt's word-editing keys to match Bash. Ctrl+W deletes back to whitespace. Alt+F and Alt+D stop at word end. Punctuation separates words. These are the Bash behaviors Elena already knows, so her reflexes for those keys carry over to the Claude Code prompt.

As for the preference, the `keybindingFlavor` setting no longer has any effect as of 2.1.261. Whatever value Elena had given it, the word-editing keys behave in the Bash manner described here.